**Fetching a skill version's content in Go**

The content of a particular skill version is available from Anthropic's API by GET at /v1/skills/{skill_id}/versions/{version}/content. In the Anthropic Go SDK no typed object wraps the reply; your code receives Go's own `*http.Response` plus an `error`. The beta method that makes this request is `client.Beta.Skills.Versions.Download`, and its positional string argument is the version.

```go
// params: anthropic.BetaSkillVersionDownloadParams
resp, err := client.Beta.Skills.Versions.Download(ctx, version, params)
if err != nil {
	return err
}
```